**An empty request during a floor-plan drag**

Midway through dragging a wall in an interior design program, Claude Opus 5.5 sends a call with no arguments, and the developer's code, unsure what is wanted, returns a screenshot. The call comes from the computer use toolset (`computer_toolset_20260801`) on the Claude API:

```json
{
  "type": "tool_use",
  "id": "toolu_01Ekh3vqB6yTs2mNc4Rw8pLd",
  "name": "cursor_position",
  "toolset_name": "computer",
  "input": {}
}
```

`cursor_position` takes no parameters, so `{}` is its complete input. It asks where the mouse pointer is, and the right reply is a brief text result such as:

```
X=512, Y=384
```

The numbers must be in screenshot pixels, measured from the top left of the full-display images that the application returns. If those images are scaled down from the real display, the operating system's pointer coordinates have to be converted to the screenshot's scale first.